**Shape of `inputs`, `outputs` and `usage` on a dream**

*Parsing the response from archiving a dream on the Claude API. Is `output_behavior` a plain string? Where are the memory store IDs and token counts?*

In the example `BetaDream` response from `POST /v1/dreams/{dream_id}/archive`, `output_behavior` is an object with a `type`, not a bare string. The memory store IDs sit in entries of the `inputs` and `outputs` arrays, and `usage` holds four token counts. This excerpt shows those fields:

```json
{
  "inputs": [{"memory_store_id": "x", "type": "memory_store"}],
  "output_behavior": {"type": "create_new"},
  "outputs": [{"memory_store_id": "memory_store_id", "type": "memory_store"}],
  "usage": {
    "cache_creation_input_tokens": 0,
    "cache_read_input_tokens": 0,
    "input_tokens": 0,
    "output_tokens": 0
  }
}
```

These shapes may change, since the Dreams API is in research preview.